Developers who add Claude as a sign-in option for an MCP connector should expect that endpoints, parameters and behavior can change, and that the feature might not suit production use. It is prerelease software, governed by the Service Specific Terms together with the developer's agreement with Anthropic, for example the Commercial Terms of Service. The name for this status is Beta Service, and it applies to signing in with Claude.